A brewery's label-printing job on `claude-opus-5-6` runs on weekends with no staff around. Monday's log shows Claude asking whether an instruction seen on screen really came from the operator, and nobody was there to answer.

This matches an extra defense for the computer use tool on Claude Platform, the tool that gives Claude screenshot, mouse and keyboard control. Classifiers automatically scan what the tool returns, such as screenshots, for potential prompt injections, which are instructions planted in content. When they identify one, they steer the model to check whether the instruction really came from the developer before acting on it.

The protection isn't ideal for every use case, including those without a human in the loop. To opt out, the developer contacts support at https://support.claude.com/en/. Even with the classifiers on, other precautions remain important, such as a minimally privileged virtual machine or container and a domain allowlist.